"Putting it all together" is the sixth part of the Claude Academy course "AI Fluency for creative work". It contains two lessons. The first is "AI roles as Delegation outcomes". The second carries the same title as the part itself, "Putting it all together", and it is the last lesson a learner reaches before the course quiz.